A developer of a recipe-planning app lets new users create an account while adding the app's connector in Claude. When something goes wrong midway, her server shows a dead-end page and Claude never learns what happened.

Signing in with Claude, a beta on Claude Platform, involves two requests. Claude's request asks her authorization server for access to the person's account, and her own sign-in request asks `auth.claude.com` who the person is. She saves Claude's request when it arrives. To report an outcome such as `error=access_denied` or `error=server_error`, she redirects using the `redirect_uri` and `state` from that saved request. The random `state` of her own sign-in request is a separate value.

Two outcomes are exceptions. An unrecognized `state` or a missing or wrong `iss` goes to an error page on her own site, and a request saved more than 30 minutes earlier gets no redirect.